**Pull request description: cut the build-checker agent down to two tools (Claude Managed Agents)**

*Change.* The agent previously loaded the whole prebuilt toolset, `agent_toolset_20260401`. It only needs to run commands and open files, so this PR switches every tool off by default and turns `bash` and `read` back on individually:

```json
{
  "tools": [
    {
      "type": "agent_toolset_20260401",
      "default_config": { "enabled": false, "permission_policy": { "type": "auto" } },
      "configs": [
        { "name": "bash", "enabled": true },
        { "name": "read", "enabled": true }
      ]
    }
  ]
}
```

*What reviewers will see in the event stream.* Tool-use events record the result of the permission check in `evaluated_permission`, and most add an `evaluation` object naming the policy behind it. After this change, a call to a tool that is switched off, such as `write`, is rejected by the server without any policy being consulted. Its event reads `evaluated_permission: "deny"` and has no `evaluation` object.

Calls that go through will show `"allow"` with `evaluation: {"type": "auto", "evaluated_permission": {"type": "allow"}}`, meaning that the server found the call safe and executed it. The other route to `"allow"` is the `always_allow` policy, recorded as `{"type": "always_allow"}`, which also means that the call ran. One exception matters if we add custom tools later: `"allow"` on an `agent.custom_tool_use` event tells our application to run the call, and does not say that it has run.

*Known risk.* The `auto` policy lets the server evaluate each call, and it does not put a person in the loop. A `bash` command that the server considers safe executes before any of us sees it, and what it does may be impossible to undo. If reviewers want to approve commands beforehand, `bash` needs the `always_ask` policy. Please say so in the comments.